A craft brewery's C# developer wants an assistant that reconciles keg deliveries against invoices, with AWS running it. Her draft definition picks a Claude model and nothing else, and she can't see where to say whose AWS permissions the assistant works with.

Claude Managed Agents, in beta on Amazon Bedrock, takes both answers when the agent is created:

| Purpose | Default name | C#, Go | Java, PHP |
| --- | --- | --- | --- |
| Inference profile ID of a Claude model | `model` | `Model` | `model` |
| IAM role the agent's sessions run as | `execution_identity` | `ExecutionIdentity` | `executionIdentity` |

Amazon Bedrock requires the second field, so her draft is incomplete without it. In C# she sets `Model` to an inference profile ID, such as `us.anthropic.claude-sonnet-5-5` in a US region, and `ExecutionIdentity` to name the role. AWS's page "Run your first agent on Amazon Bedrock AgentCore Runtime" gives that field's format and sample requests.